**`GET /queryAll` and `GET /query?explain=<soql>` in Salesforce**

`GET /queryAll` is a Salesforce REST API endpoint that behaves the same as `GET /query`, the call that runs SOQL queries, with one difference: its results also include soft-deleted records (those with `IsDeleted=true`) and archived records. `GET /query?explain=<soql>` returns the query plan for a statement, covering index usage, cost and cardinality. The Salesforce reference in Anthropic's claude-tag-plugins repository suggests the explain form for diagnosing slow or selective queries.

```
GET /queryAll?q=<soql>
GET /query?explain=<soql>
```